**Each time my agent picks the project up in a new context window, Claude has to work out again how to launch the dev server and run the linter. It's getting tedious to watch. Any fix?**

Encourage Claude to write a setup script, for example `init.sh`. The script should gracefully start the servers and run the test suites and linters. Once it exists, Claude can use it when continuing from a fresh context window, which prevents that repeated work. The very first context window of a multi-window task is a good moment to ask for it, since that window is best spent on the framework: writing tests and creating setup scripts before the todo-list work begins.